**Q: Is there a standard-library-only way to cap how long a Claude bash tool command runs in Python?**

Yes: `concurrent.futures`, `os` and `signal` are enough. This helper expects a `session` object that wraps a persistent bash process running in its own process group, with `execute_command`, `restart` and `process` members:

```python
import concurrent.futures
import os
import signal


def execute_with_timeout(session, command, timeout=30):
    with concurrent.futures.ThreadPoolExecutor(max_workers=1) as pool:
        future = pool.submit(session.execute_command, command)
        try:
            return future.result(timeout=timeout)
        except concurrent.futures.TimeoutError:
            os.killpg(session.process.pid, signal.SIGKILL)
            session.restart()
            return f"Error: command did not finish within {timeout} seconds"
```

A one-worker thread pool runs the command while `future.result(timeout=timeout)` waits, 30 seconds by default. If the command finishes, you get its output. On `concurrent.futures.TimeoutError`, the helper kills the process group, restarts the session and returns the error string, which you send to the Claude API as an error `tool_result`.